Imagine explaining your company's infrastructure to an engineer who just joined: where the code lives, which buckets are yours, which services matter. That style is the right one for telling Claude Code's auto mode classifier what to trust, because it interprets the text as natural-language rules. Regular expressions and tool patterns are the wrong format. A line such as `"Source control: github.example.com/acme-corp and all repos under it"` is a typical entry in `autoMode.environment`.